**Q: Subagents come supported out of the box in the Claude Agent SDK, right? And what do they buy me?**

Right, the Claude Agent SDK supports subagents by default. Anthropic's September 29, 2025 article gives two main reasons to use them. The first is parallelization: several subagents can work on different tasks simultaneously. The second is context management: each subagent has its own isolated context window and sends only relevant information back to the orchestrator, not its full context. Anthropic says this makes subagents ideal for sifting through large amounts of information where most of it won't be useful. Its example email agent could run search subagents in parallel and receive only relevant excerpts rather than full email threads.